Instead of guessing how many tokens are left during a long tool-using job, Claude Haiku 4.5 and Claude Sonnet 4.5 (the latter retired on Anthropic-operated platforms) get a fresh figure after every tool call. No other model gets these updates, and there is nothing to enable. If 35,000 of 200,000 tokens have been spent, leaving 165,000, the Claude API delivers the news through its context awareness feature in a `<system_warning>` tag:

```xml
<system_warning>Token usage: 35000/200000; 165000 remaining</system_warning>
```